**Do people at Syracuse just type questions into Claude, or do they hook it up to their other work tools?**

They do more than type text prompts, according to Anthropic's case study on Syracuse University. Ryan Elstad, Senior Director and Architect for the university's Data and AI team, pointed to rapid adoption of Claude connectors such as Microsoft 365, Confluence and Jira. The case study also reports that the majority of Claude conversations at Syracuse include file uploads rather than text-only prompts. Both observations are part of the case study's account of growing adoption after the university licensed Claude for all students, faculty and staff in October 2025.